A veterinary clinic chain runs two Anthropic organizations: a Claude Enterprise one for staff and a Claude Console one for its appointment chatbot. Its developer wants a single script that splits both bills by cost code.

Only the first organization can be split that way. The Usage and Cost Analytics API can group usage and cost by claude.ai project or by project tag, a label on a project with a key such as `cost_code` and a value such as `CC-4410`. Both groupings are in beta, under the header `analytics-usage-cost-2026-08-24`, and they are available only to Claude Enterprise organizations that have access to project tags. The developer should confirm that access first, then use an Analytics API key with the `read:analytics` scope; a parent organization's key can't report by project tag. For the Claude Console organization, the same API breaks down cost by workspace instead.